**Q: My understanding is that the Railway connector for Claude is read-only: it looks at my setup and reports back, but it can't change anything. Correct?**

No, the Railway connector lets Claude take actions as well as read information. Claude can create new Railway projects, deploy services from the GitHub repositories that you have connected, redeploy services, and manage feature flags. The connector's tool list includes names such as `create-project`, `create-deployment`, `redeploy` and `set-feature-flag`. For example, you could ask Claude to start a new project and deploy a service into it from one of your connected GitHub repositories. One safeguard applies: destructive actions are gated behind explicit confirmation.